An agritech company's config file has a single company-wide flag that decides who gets enterprise safeguards. The company sells two Claude features to farm cooperatives, a crop-advice chat and a soil-report summarizer, and the flag fits neither well.

With Enterprise Frontier Safeguards (EFS), each offering is classified as promptable or non-promptable on its own. The classification decides which end customers (your own customers) can receive EFS and how many user profiles you need.

- **Promptable:** only eligible end customers, eligible when first served. Use a single profile each, or two if they serve Claude to their own customers.
- **Non-promptable, on Claude Platform:** all end customers, under one profile marked as non-promptable. Those who store their own safety data and review their own Safety Cases must be eligible and need separate profiles.

Replace the flag with one setting per offering. For non-promptable offerings on cloud platforms, ask your account team first.